**How to request fixes with the Griffin31 plugin's remediate skill**

The Griffin31 plugin in the Claude marketplace is built for working a Griffin31 account. Its listing describes four jobs: picking where to start, planning what to fix, remediating it in the Microsoft portals, and tracking the work in Griffin31 cases. This guide covers the third job, remediation, which means carrying out the fixes that Griffin31 recommends.

1. **Add the plugin.** The Griffin31 listing has an "Add to Claude" link. The plugin includes a Griffin31 connector, which connects to api.griffin31.ai, together with two skills: get-started and remediate.

2. **Decide which recommendations to act on.** The remediate skill works on Griffin31 recommendations, and its description refers to requests for them in terms of "recommendation keys." A request can cover a single key or several.

3. **Ask for the fix.** The skill's description names three verbs that call for it: fix, apply and remediate. It is meant for use when the engineer asks to do any of these to one or more recommendation keys.

4. **Expect changes to go one by one.** According to the listing, remediate works in the customer's Microsoft admin portals, "one approved change at a time." A request that covers several keys is still described as proceeding through individually approved changes.

5. **Track the work.** Griffin31 cases are where the listing says the work is tracked.